# Pairing session: "Where did the schema go?" in the Claude C# SDK

*Two developers look at a C# call that uses JSON outputs, the Claude API feature that makes a reply follow a JSON schema.*

```csharp
var client = new AnthropicClient();

var response = await client.Messages.Create<Rsvp>(new MessageCreateParams
{
    Model = Model.ClaudeOpus5_6,
    MaxTokens = 1024,
    Messages = [new UserMessageParam { Content = "Extract the RSVP: Tom Berg says he can't come." }],
});

public record Rsvp
{
    public string Name { get; set; } = "";
    public bool Attending { get; set; }
}
```

**Mei:** In TypeScript I write `output_config: { format: zodOutputFormat(RsvpSchema) }`, with the helper imported from `@anthropic-ai/sdk/helpers/zod` and the schema built with `z` from `"zod"`. I see no schema in these parameters.

**Dario:** It is the type argument. `Create<Rsvp>` tells the SDK to derive a JSON schema from the record and transform it, so the parameters need only `Model`, `MaxTokens` and `Messages`. A plain class works as well as a record.

**Mei:** For me the helper transforms the schema, and `client.messages.parse()` validates the reply and gives me a typed `parsed_output`. How do you read the result?

**Dario:** Each text block is parsed back into `Rsvp`, so I ask the blocks:

```csharp
if (response.Content.Select(block => block.Parsed()).OfType<Rsvp>().FirstOrDefault() is { } rsvp)
{
    Console.WriteLine(rsvp);
}
```

`FirstOrDefault()` can come back with nothing, and `is { } rsvp` enters the branch only when a value exists.

**Mei:** So the method is not called `parse` everywhere.

**Dario:** No. C# has the generic `client.Messages.Create<T>()`, Java calls `client.messages().create(params)`, and PHP calls `$client->messages->create()`. Go sends a struct schema through `client.Beta.Messages.New`, since that feature is in beta there.